**Code Mode in Claude Code: tool calls written as JavaScript**

Claude Code gives Claude tools such as Bash, Read, and Edit. In the ordinary way of working, Claude asks for these tool calls directly, and it reads each result before it chooses its next move. Code Mode, which Anthropic announced as a beta on November 12, 2026, offers a different arrangement. It is an experimental opt-in in which Claude writes JavaScript that calls the user's tools and reads back only what it needs. The supported models are Claude Opus 5.5, Claude Sonnet 5.5, Claude Haiku 5.5, and Claude Fable 5.2.

One piece of that JavaScript makes several tool calls in a single step. Anthropic's changelog entry names three things the code can do. It can call MCP tools, so they are among the tools within its reach. It can take the result of one call and use it in the next call. Finally, it can return just the portion that Claude needs to read, which is the behavior behind the entry's title, "Code Mode trims tool output in Claude Code."

Anthropic illustrates the trimming with a question about Slack. A user asks how many messages a Slack thread contains, and what comes back to Claude is a number, in place of the whole thread.